**Newbie here. I attached a GitHub repo to a Claude Managed Agents session without saying which revision. What does it get, and how do I choose?**

It gets the repository's default branch, which is what happens when `checkout` is omitted from a `github_repository` resource in the Managed Agents beta. To choose, add `checkout` in one of two forms. `{"type": "branch", "name": "main"}` picks a branch by name, and the commit form pins an exact revision:

```json
{
  "type": "github_repository",
  "url": "https://github.com/owner/repo",
  "authorization_token": "ghp_...",
  "checkout": { "type": "commit", "sha": "..." }
}
```

This object goes in the `resources` array of the CreateSession body. Both `url` and `authorization_token` are required, while `checkout` is optional.